**Filter org limits by model?**

*Rate limits, organization level, just one model. Python. Possible?*

Yes. The Claude Admin API reports an organization's rate limits at `GET /v1/organizations/rate_limits`, and the Python SDK method accepts `model` and `group_type` arguments:

```python
client.beta.organization.rate_limits.list(model=..., group_type=...)
```

From a shell, the `ant` CLI equivalent is `ant beta:organization:rate-limits list`. The list is paginated, so page through it rather than assuming one response holds everything.

On API version `2026-10-21`, `group_type` still works as a query parameter, but the response no longer contains a `group_type` field. Read `group.type` in the response, because no error flags the missing field. The SDK method exists in releases from August 26, 2026 on.